**Design Note: Bringing Claude's Open Targets Connector to a Target Selection Committee**

**Context.** A target selection committee evaluates potential drug targets, weighing evidence of disease association against safety risk. The Open Targets connector lets Claude draw on the Open Targets Platform for both questions.

**Users.** Two groups on the committee match the connector's intended audience. Target discovery scientists use it to identify novel therapeutic targets. Research directors, team or project leads and portfolio managers use it for strategic decisions and portfolio management.

**Rollout.** The organization is on a Claude Team or Enterprise plan, so an Organization Owner adds the connector. The owner navigates to Admin settings > Connectors, clicks "Browse connectors", selects "Open Targets" and clicks "Add to your team".

**Query pattern 1: association strength.** A discovery scientist can begin from a disease, as in "What are the top five targets associated with Alzheimer disease?" The result is a ranking of targets by overall association score, with the evidence broken down across multiple data types. Follow-up questions about the targets and the evidence continue from that answer.

**Query pattern 2: safety.** A translational scientist assessing targets for an anti-inflammatory programme begins from a target instead:

> Are there known safety events associated with targeting PTGS2?

This scientist needs the safety profile for risk-benefit discussions, including known adverse events and evidence from clinical trials, post-marketing surveillance and genetic studies. The Platform returns safety information drawn from multiple sources. The scientist can examine it in more detail and compare it with the information for other targets under consideration.